**Reconnecting to a Claude Managed Agents session without gaps or duplicates**

A client that connects late misses whatever happened before it connected, since the live feed carries only later events. That is why the feed should be open before the first event is sent. After a dropped connection, reopen the feed, fetch history to learn which IDs you already have (add `types[]=` to filter), and ignore those IDs as new events arrive. History comes from the first path below, and the Claude Managed Agents SSE stream is the second:

```
/v1/sessions/:id/events
/v1/sessions/:id/events/stream?beta=true
```